**Finding out which members a Plugin is for**

To see which members an organization-owned Plugin is meant for, a Claude Enterprise administrator reads the Plugin's installation settings. The Claude API returns them newest first, sorted by when each was created, in response to a GET request on `/v1/organizations/plugins/{plugin_id}/installation_settings`. That operation is named List Plugin Installation Settings and belongs to the Plugins API, which Claude Console organizations and organizations that have enabled HIPAA readiness cannot use.